**My "null means Default Workspace" check for API keys**

Our audit tool treats a `null` `workspace_id` on a Claude Admin API key as "belongs to the Default Workspace." How do I port that to API version `2026-10-21`?

**Answer:** That check was ambiguous to begin with. In `2023-06-01`, `workspace_id` is `null` for keys scoped to the default workspace and also for keys scoped to the organization.

Version `2026-10-21` removes the field in favor of `scope`, where a default-workspace key reports a real ID. First look up that ID: call List Workspaces with `include_default=true` and pick the workspace whose name is `"Default"`. Then compare each key's `scope.workspace_id` against it. Organization-scoped keys have `{"type": "organization"}` as their `scope` and no `workspace_id`, so they won't match.